When a developer already holds the ID of an external key config and wants to read that one config back from the Claude API, the request is an HTTP GET with the ID as the last path segment. A config with the ID `ekey_01SDCCSbTxrXDpWc1phhtcfK`, for example, is fetched from `/v1/organizations/external_keys/ekey_01SDCCSbTxrXDpWc1phhtcfK`, provided that it sits in the caller's organization. This operation is named Get External Key.